An agent on Claude Sonnet 5.6 adjusts its `tools` halfway through a session, resends the history with Claude's earlier thinking blocks, and gets a 400 from the Claude API. The cause is that each thinking block is bound to whatever preceded it: `system`, `tools` and every earlier message. Altering one of these fails the prefix check on models with preserved thinking, the feature governing reuse of returned reasoning. The error text to look for is `The block is bound to a different conversation`.